**Scored every round, never read**

Some eval cases get a fresh score after each change to a Claude-powered app, yet their transcripts stay closed to the analyzer that proposes those changes. The reason is that the analyzer fixes the specific cases it sees, so only unseen ones give a trustworthy result. Those closed cases are the test set, made up of everything outside train, the slice the analyzer does read. Under this train/test arrangement, the default for eval hill-climbing, the best round and the reported headline both come from test.